A freelance developer named Tomás already builds his client projects on Claude Opus 5.5. One client has asked for quicker replies and a smaller monthly invoice, and Tomás wonders whether the same model family offers something that fits.

The model to look at is Claude Sonnet 5.5. Anthropic describes it as joining Opus 5.5 on the Claude Platform "as a faster, lower-cost complement." The word complement means the two models are positioned to sit alongside each other. Anthropic gives this description in introducing its on-demand webinar "Building with the Claude 5.5 Family: Choosing the Right Model and Getting More from Every Token," which covers which tasks to run on each of the two models. Tomás can watch that session to work out which parts of his client's workload are ready to move to Sonnet 5.5.